Deleting a permission is sometimes the way to get an Azure subscription verified. Claude Platform's Verification Portal supplies two commands for the setup, and linking can stall at “Couldn’t verify access” when Anthropic's app received its role by some other route, such as the Azure portal. Remove that grant, then get a subscription owner to rerun command number two. The grant to look for is the app's Reader role assignment.